**How to add a helper to the Anthropic SDK for Rust**

In the anthropics/anthropic-sdk-rust repository, a helper is hand-written code that adds methods to a generated type. These steps follow the rules in the repository's CLAUDE.md.

1. **Work in a hand-written location.** Helpers belong in `src/helpers/`. The other hand-written parts are `src/platforms/`, `src/credentials/` (apart from `cache`), the `custom` modules of `src/dispatch`, `src/error` and `src/telemetry`, `src/lib.md`, `examples/` and `README.md`. Put the new methods in an `impl` block in the helper's own file.

2. **Lay out the module.** If it has a folder, it is `foo/mod.rs`, never `foo.rs` beside `foo/`. Do not use `#[path]`.

3. **Follow the naming pattern.** A value is built with `new(required…)` and setters named after the field. For a list, `tools([…])` replaces it and `add_tool(…)` appends to it. If the helper sends one request, it returns a `Call`.

4. **Leave data as it is.** A helper does not clean up, guess or repair unless its docs say so. A reply goes back into a request as it came, and a reply that does not fit its type is an error.

5. **Make costs visible.** A cost is asked for at the call, as with `accumulate()`. Anything that clones or buffers says so in its docs.

6. **Format the code.** Imports from one crate form one `use` statement, which is rustfmt's `imports_granularity = "Crate"`. Write the contents of `json!` as JSON: `{ "a": 1 }` on one line if it fits, otherwise one key or item on each line. Give any `allow(dead_code)` a reason that says when it can go.